**Is skipping the concurrency check on Claude Managed Agents updates ever the right call, or is it always sloppy?**

There is a case where it fits: a hand-rolled sync loop that owns the agent. A typical example is a CI script that pushes checked-in agent definitions with `agents.update()`. Leaving `version` out of the update makes it apply unconditionally, so the script never has to handle the 409 that a mismatched `version` returns.

The cost is silence. Suppose a teammate tweaks that agent while the script is running. The most recent update replaces the concurrent one, and no error reaches either side. Ownership is the condition that makes this acceptable. For interactive callers, and as the general default, send the current `version`, then re-read and retry on a 409.